An operations manager at a small animal shelter uses Claude by typing questions into a conversation, and she wonders what else there is beyond that. She also missed the chance to attend any training in real time and wants something she can watch on her own schedule.

Anthropic's webinar "Claude for Nonprofits: Moving Your Workflow Beyond Chat" fits both needs. It was presented as a live, hands-on session and is available on demand. Its subject is what comes after chat, namely Projects, Skills and Connectors. In the webinar's examples, a Project holds grant context, a Skill codifies a team's best prompt, and a Connector pulls donor data from its source. These steps are shown on real nonprofit workflows so that viewers can see exactly what changes at each one. The featured speaker is Melissa Heinz of Beneficial Deployments at Anthropic.